An orchestra's ticket-pricing team has booked an afternoon to put a key-injecting proxy in front of its agent sandboxes on Kubernetes. Their platform engineer wants to know what to check on the cluster beforehand.

The proxy is the egress gateway, `cma-egress`, of self-hosted Claude Managed Agents. Three questions decide whether the cluster needs work before the install:

1. Does it run on Azure Kubernetes Service (AKS)? Then it has to meet the AKS requirements for `gateway` mode.
2. Does it use node-level DNS? Switch that off on the sandbox nodes. A sandbox that can reach node-level DNS fails its startup checks.
3. Do the team's own network policies allow cluster DNS? Exclude the sandboxes from those policies.

The orchestra's cluster has a policy of the third kind, so the engineer takes the sandboxes out of it first and then moves on to checking the server's ports.